A logistics company already reaches Claude through Amazon Bedrock from its .NET back end. Hannah, the lead engineer, wants to add agents that chase delayed shipments, and she would like them on Bedrock too, so that the team does not split its work across two providers.

Claude Managed Agents on Amazon Bedrock is the fit, and the package version matters. The Anthropic C# SDK's Anthropic.Bedrock package added support for Claude Managed Agents on Amazon Bedrock in version 1.1.0, released on 2026-12-01. An earlier release, 0.3.0 from 2026-04-08, had added support for Claude Managed Agents, but 1.1.0 is the release that named Amazon Bedrock. Hannah's project pins Anthropic.Bedrock 1.0.0 from 2026-10-21, so she should raise the reference to 1.1.0 or newer before she starts on the shipment agents.